# How to Restrict Which Tools an Agent Can Use

Securing tool access is Phase 5 of the agent implementation workflow in Anthropic's guide "Zero Trust for AI Agents". The guide calls tool access one of the highest-risk surfaces in agentic deployments, since one compromised agent can cause widespread damage when tools lack proper controls. It names five controls: tool allow-listing, capability restrictions, parameter validation, sandbox execution and approval escalation. The steps below cover the first two.

1. **List the permitted tools for each agent function.** Keep the list explicit instead of permitting any tool that becomes available.

2. **Deny by default.** Reject every invocation of a tool that is not on the list.

3. **Enforce the list at the agent.** Use allow/deny permissions directly at the agent level. The form depends on the framework: some require tools to be handed to the agent explicitly, while others hold them in a resource pool.

4. **Enforce it again outside the agent.** This second front matters if the agent or its environment is compromised. The easiest method, the guide says, is to require authentication for tools, either certificate-based authentication on an API interface or short-lived tokens bound to the calling agent's identity. Static API keys are not acceptable for this purpose, even at the level the guide calls Foundation.

5. **Narrow what each permitted tool can do.** An email tool might be limited to reading, with sending placed behind separate authorization. A database tool might allow queries while prohibiting schema changes. In larger enterprise services such as Active Directory, these limits typically take the form of role-based access controls (RBAC) on the provisioned account.